"I cleared the setting, so why is it still launching big parallel jobs?" The question comes from a developer at a used-car listing site, whose update to the photo-tagging agent looked like this:

```json
{"multiagent": {"type": "multiagent_20261001", "workflows": null}}
```

In Claude Managed Agents (beta), an `agents.update()` on an agent that already has a `multiagent_20261001` block merges into that block, and `null` there means reset. The key goes back to its default, and so does every key inside it. The default for `workflows` is enabled, so dynamic workflows, the runs in which the agent spreads work over many agents, stayed on, with the settings inside `workflows` reset as well.

To switch them off, the update sends `workflows: {"type": "disabled"}`. To leave a key as it is, the update omits it.